For affiliate promotion on TikTok Shop, a seller may need to discover relevant creators and influencers, pick suitable partners for products and video content, and get outreach to those creators ready. A plugin in the Claude marketplace is listed as helping with each of these steps within the seller's AI workflow. That plugin is AfterShip Channels for TikTok Shop.